Measured expectations from Anthropic's published cost-optimization runs describe which way a Claude API cost lever moves the bill and roughly how far. They are directional and carry no guarantee for any particular application. A project can use them to anticipate an effect, but the figure is not yet its own. It becomes true for that project through validation there, which in the claude-api skill's `cost-optimize` workflow is the job of the Step 3 validation loop.